Jamal downloads two summary files from the Claude for Government Analytics page, one with **24 hours** selected and one with **90 days**. The usage totals differ as he expected, but the credit numbers are identical, and he wonders whether the second download failed.

Both files are correct. CSV exports from the **Download** menu follow the view and the time window selected on the page, and the **Summary** file has the usage totals for that window. Any credit figures in the Summary file, however, are the account's latest, whichever window is selected. Jamal should label them as current values in his report rather than as values for the period. Before downloading, he should also confirm whether **Anthropic-managed tiers** or **Self-managed tiers** is open, since an export covers only the selected view.